"Not found" errors appear in the logs of a firm that resells Claude API access to a genealogy-research service, always when a user returns to a running conversation. Moments later the chat carries on. A background worker has been continuing those chats under the reseller's internal test label.

The service has a `passthrough` user profile, which identifies a company that buys API access from you. Its chats use message threads, which later requests continue. When a conversation switches between the `passthrough` ID and any other ID, or no ID, the request to continue the thread returns a `404` error. The SDK thread helper then replays the conversation in a new thread, which explains the recovery.

The worker should read the service's `uprof_` ID from the customer record and send it in the `anthropic-user-profile-id` header on every request in the conversation.